**Q: In the alerts table of the claude-tag-oncall handoff, an alert I acknowledged counts as actionable, doesn't it?**

No. In the `oncall-handoff` template from Anthropic's claude-tag-oncall plugin, "Actionable" means a human did something other than acknowledge. The table looks like this:

```
| Alert | Count | Actionable? | Verdict |
|---|---|---|---|
| <monitor name> | <n> | yes / no / once | <what it meant, or a tuning proposal> <thread link> |
```

It lists the monitors behind most of the fires, usually a handful, and then one aggregate line for the rest: "`<k>` other monitors, `<n>` fires". Every row links the Slack thread where that alert was handled, plus the incident channel when one exists.